**Q: Am I right that the first pass of the Claude for Healthcare fraud-detection skill doesn't call a model at all?**

Yes. The first stage, called Detect, makes zero model calls. It runs 22 deterministic detectors, labeled D1 through D22, which catch what rule engines catch: NCCI PTP/MUE edits (the National Correct Coding Initiative's procedure-to-procedure and medically unlikely edits), OIG and state exclusions, impossible days, global-period unbundling, opt-out billing and TPL (third-party liability).

A model enters only afterward, in the Adjudicate stage, which takes up the judgment calls that a rule engine can't make. The skill is part of Anthropic's healthcare plugin in the anthropics/healthcare repository.